Cost per task is the total spent to get a task completed, and for comparing Claude models it matters more than cost per token. The two can diverge significantly. A frontier model that solves a difficult problem efficiently often costs less per task than a smaller model struggling with it, even at a higher token price. Better judgment lets the frontier model spend tokens on what matters and makes it more likely to finish in one careful pass with fewer follow-up prompts.